`/mnt/session/outputs/` is the output directory of a Claude Managed Agents (beta) session. Files that the agent writes there can be listed and downloaded afterward. In Python, the listing is scoped to the session by passing its ID as `scope_id`, along with the `managed-agents-2026-04-01` value in `betas`. The result also includes files mounted as inputs, and fresh outputs can take about 1 to 3 seconds to show up after the session goes idle.

```python
files = client.beta.files.list(
    scope_id=session.id,
    betas=["managed-agents-2026-04-01"],
)
```